# Design note: nightly ticket triage on a self-hosted environment

**Goal.** An agent escalates and closes tickets every night, using a memory store and our self-hosted environment. We will use a scheduled deployment in Claude Managed Agents, the beta feature that creates a session autonomously at each cron firing. Nightly triage has the predictable cadence that the feature is meant for.

**Resources.** Deployments on self-hosted environments may attach `memory_store` resources, provided an SDK worker is in place, so we will run one. We will not attach `file` or `github_repository` resources, since both need a cloud environment. If the job later needs either type, the deployment has to target a cloud environment.

**Creation path.** The Console is ruled out for the memory store, because its deployment form omits that choice when the environment is self-hosted. The attachment goes through the API or SDK, and our provisioning script uses raw HTTP. It sends JSON to `https://api.anthropic.com/v1/deployments` with these headers:

```
x-api-key: $ANTHROPIC_API_KEY
anthropic-version: 2026-10-21
anthropic-beta: managed-agents-2026-04-01
content-type: application/json
```

The core fields of the body are `name`, `agent`, `environment_id`, `async_tools`, `initial_events` and `schedule`.

**Starting event.** Each run opens with a `user.message`. The alternative, `user.define_outcome`, relies on a grader scoring an artifact, and changing ticket records in another system yields none.

```json
"initial_events": [
  {"type": "user.message", "content": [{"type": "text", "text": "Run the nightly ticket triage."}]}
]
```

**Possible follow-up.** A second deployment might compile a weekly triage report and post it for the team. That job has a single deliverable, so it would start with `user.define_outcome` and a rubric despite the posting step.